Out of three open tabs, only one got a new URL after a click. An application running the Claude API's browser use tool (`browser_toolset_20260801`) still lists all three, since `tabs` is always the complete inventory. A changed URL is one reason to report. A changed title, a different active tab, a different set of open tabs, or `state_changes` to report are the others. On members besides `new_tab`, `switch_tab`, `close_tab` and `list_tabs`, the report is optional. It travels in the tool result as a `browser_state` content block.